Choosing the right tool for a GoHighLevel task in Claude involves searching the MakeBox MCP catalog for the capability that is needed and picking a tool registered there, with the schema and restrictions that currently apply to it. The MakeBox for GoHighLevel plugin, which brings the GoHighLevel CRM to Claude, gives this search-and-select job to its makebox-ghl-api skill.